Nadia leads engineering at a company that sells scheduling software to dental clinics. Her organization uses the Claude Platform, and every Friday she asks developers to estimate how often they coded with Claude Code that week. The answers are guesses, and she wants real numbers for an internal dashboard.

The Claude Code Analytics API replaces that survey. It reports daily Claude Code metrics for each user: sessions, lines of code, commits, pull requests, tool acceptance, and estimated cost by model. That covers how often people work in the tool, what code changes result, and how tools get used.

The API is part of the Admin API, so Nadia calls it with a Console Admin API key, which has the form `sk-ant-admin01-...`. An organization admin creates that key on the Admin keys page in the Claude Console, at https://platform.claude.com/keys/admin-keys.